An educational robotics company lets teachers choose a Claude model from a dropdown. The developer wants to flag the choices that work with quick replies plus a backup model for declined questions.

That pairing is fallback with fast mode: a request sets `speed: "fast"`, and another model attempts it after a refusal. These models are listed as supported:

- Fable: `claude-fable-5-2`, `claude-fable-5-1`, `claude-fable-5`
- Mythos: `claude-mythos-5-2`, `claude-mythos-5-1`, `claude-mythos-5`
- Opus: `claude-opus-5-6`, `claude-opus-5-5`, `claude-opus-5`
- Sonnet: `claude-sonnet-5-6`, `claude-sonnet-5-5`
- Haiku: `claude-haiku-5-5`

The list does not promise that every attempt runs fast. In server-side fallback, an entry with no `speed` of its own runs at fast speed only when the request sets `speed: "fast"`, you have fast mode on that model, and its fast mode rate limit has room. Otherwise it runs at standard speed.